The "Get more Claude" card appears in Settings in the Claude app for iOS. It carries an "Upgrade" button, and tapping that button is the entry point for subscribing to Claude Pro. After "Upgrade," the user taps "Get Pro plan" and follows the payment instructions to finish the in-app purchase.